A network engineer at a bank has been asked how an AI model could be linked to the bank's internal systems, and he wants to know what kind of connection is on offer. Anthropic's financial services guide to building autonomous AI agents describes one for Claude in Amazon Bedrock, AWS's fully managed service. With private endpoints in the customer's VPC (virtual private cloud), a financial institution can connect Claude to internal systems while maintaining complete isolation. The guide calls this critical for sensitive use cases and names anti-money laundering analysis as its example. For the engineer's diagram, the arrangement has three parts: the internal systems, the private endpoints in the bank's own VPC, and Claude in Bedrock. The claim of complete isolation is the guide's.